Claude Models on Google Cloud (Google managed) supports threshold compaction, the Messages API beta that summarizes older context at a token threshold, for the same models as Microsoft Foundry (hosted on Anthropic). The shared list consists of Claude Fable 5.2, 5.1 and 5; Claude Mythos 5.2, 5.1 and 5; Claude Opus 5.6, 5.5, 5, 4.8, 4.7 and 4.6; Claude Sonnet 5.6, 5.5, 5 and 4.6; and Claude Haiku 5.5.